Anthropic's Product Support team handles Claude and Console requests asynchronously. For users whose plan and role include human support, a conversation begins with Fin, the AI support bot. If the issue needs additional investigation or the team's input, Fin passes the inquiry along, and a specialist investigates and then answers inside that same conversation. How long the answer takes varies by plan and by how severe the issue is.